Setting `ANTHROPIC_API_KEY` supplies the credential for Rate Limits API calls made through the Anthropic SDK's default client or through the CLI. Both read the Admin API key from that environment variable. The Python example below passes no key in code, so the variable must hold the Admin API key when the script runs.

```python
client = anthropic.Anthropic()

rate_limits = client.organization.rate_limits.list()
```